"Here's the content of /memories/customer_service_guidelines.xml with line numbers:" introduces a saved file that an application hands back to a Claude 4 or later model. The file's lines come next, each led by a number and a tab character, so the fourth line appears as `     4\t- Use empathetic language`. That layout is the example `tool_result` content, meaning the application's reply, for a `view` command aimed at a single file in the memory tool on the Claude API.